**How does a worker on a second VM find the server?**

*Until now my worker and the self-hosted Claude Managed Agents quickstart stack shared one box. I'm adding a worker on a separate VM. Same URL as before?*

No, the right address depends on where the worker runs:

- **On the machine that runs the quickstart stack:** `http://127.0.0.1:8400`
- **On another machine:** the `https` address of the TLS proxy that you put in front of the server

Your new VM is the second case, so it needs a TLS proxy in front of the server and uses that proxy's address. When you create an environment and key for such workers with `cma-server-admin bootstrap`, pass the proxy's address as `-base-url`. The admin CLI contacts the server at the same address, so run it somewhere that can reach the proxy.